`message_start` is the streaming event to watch if you use cache diagnostics, the Claude API feature that compares a request with the previous one to explain a prompt cache miss. In a streamed response, the `diagnostics` field appears on this event, and it appears in full. It takes the same three possible values as in a non-streamed response: `null`, an object whose `cache_miss_reason` is `null` because the comparison was still running, or an object with a `cache_miss_reason` attached.